Bits of old text linger on Fatima's screen when she runs Claude Code fullscreen: half a line from an earlier reply sits in the wrong row. She is a game developer, and she has taken to restarting the session whenever the clutter gets bad.

Fullscreen rendering normally sends incremental updates. The environment variable `CLAUDE_CODE_ALT_SCREEN_FULL_REPAINT`, set to `1`, makes Claude Code repaint the entire screen on every frame instead. It is intended for this symptom of stale or misplaced text fragments in fullscreen mode.

```bash
export CLAUDE_CODE_ALT_SCREEN_FULL_REPAINT=1
claude
```

If that clears the fragments, she can keep the `export` line in her shell's profile file. Claude Code enables full repainting automatically for background sessions and agent view on Windows, so no variable is needed there.